`{"type": "any"}` and `{"type": "tool", "name": "..."}` are the two values of the Claude API's `tool_choice` parameter that force tool use. With `any`, Claude must use at least one tool. With `tool`, Claude must use the tool given in `name`:

```json
{
  "tool_choice": {"type": "tool", "name": "get_weather"}
}
```

Both values work only on models that support forced tool use, such as Claude Opus 5 and Claude Fable 5. Models including Claude Opus 5.6 and Claude Sonnet 5.6 return a 400 for them.